The difference between asking questions and getting work done is how Anthropic frames the term "agentic AI" when it introduces Cowork. In the future of AI at work that the company describes, Claude goes beyond answering questions and actually does the work alongside the user. Both ideas come from the Anthropic webinar titled "The Future of AI at Work: Introducing Cowork", which sets out to explain what agentic AI really means in practice.